Getting insights out of sales calls and emails and into other apps without a manual step is the capability claimed by one Claude marketplace listing. In the listing's words, the product "captures every call and email, extracts key insights, and syncs intelligence to your other apps automatically." The product described this way is Attention, whose connector lets users work with their client conversations directly from Claude.